Microsoft Foundry (hosted on Azure) supports fallback credit, the Messages API beta that reduces the cost of retrying a refused request on another model, for fewer models than Microsoft Foundry (hosted on Anthropic). The Azure-hosted list holds Claude Opus 5.5, Claude Opus 5, Claude Sonnet 5.6 and Claude Sonnet 5.5. The Anthropic-hosted list has those four plus six more: Claude Fable 5.2, Claude Mythos 5.2, Claude Fable 5.1, Claude Mythos 5.1, Claude Fable 5 and Claude Opus 5.6.